# Briefing: Key Design Decisions Behind Brand Voice

**Subject:** the Brand Voice plugin for Claude Cowork, built by Tribe AI, which discovers brand materials, generates guidelines and enforces them on AI-generated content. Its README lists six key design decisions, and the characterizations below are the README's.

**Enforcement model.** "Voice is constant, tone flexes" is presented as a clear mental model for enforcement. Voice stays the same throughout, while formality, energy and technical depth adapt to the context, such as a cold email, an enterprise proposal or a LinkedIn post.

**Accountability in discovery.** The discovery agent is called "autonomous but accountable." It is designed to show its work, with provenance and conflicts.

**Handling ambiguity.** Open questions are the items the plugin surfaces for team discussion when it cannot resolve something, for example conflicting documents or missing guidelines. They are treated as "a feature, not a failure," and every ambiguity includes a recommendation.

**File organization.** Skill files follow progressive disclosure. Frontmatter stays lean, each `SKILL.md` stays focused, and the detail is placed in the `references/` folder.

**Search.** Notion AI Search serves as the federated discovery engine. By the README's count, one API searches 8+ platforms via connected sources.

**Native integrations.** No MCP connector is needed for Google Drive or Slack, because both are native Claude integrations. They become available as tools when the user connects them in Claude Desktop or Cowork.